**One pipe cannot carry both a key and a request body**

The `ant` CLI for the Claude API can take a request body on standard input, and it can also take a credential there, but not both in one command. Reading a credential consumes all of standard input, so the request body has to move to flags. For an API key the flag is `--api-key-stdin`, and for a bearer token it is `--auth-token-stdin`.

```bash
cat key.txt | ant beta:agents create --api-key-stdin \
  --name "Research Agent" --model '{id: claude-opus-5-6}'
```

Here the beta agent's name and model travel as flags.